**Q: Going by the name, I assume the DevExpress Office & PDF File API plugin only handles Office documents and PDFs. Is that right?**

No, the coverage is wider than the name suggests. According to its Claude marketplace listing, the plugin's skills span ten areas: Spreadsheet, Word Processing, legacy PDF, new PDF (CTP), Presentation, Barcode, Unit Conversion, Excel Export, Zip, and AI-Powered Extensions. Barcode, Unit Conversion and Zip sit alongside the spreadsheet, word processing, presentation and PDF topics you expected. PDF appears twice in that list, once as legacy PDF and once as new PDF, and the listing attaches the label CTP to the new one. All ten are presented as DevExpress Office File API skills for headless .NET document automation.